Public and Private are the two initial visibility options offered when a user creates a Claude project on a Team or Enterprise plan. Public lets everyone in the organization view and use the project. Private limits viewing and use to members who have been invited. The Public option assumes that the organization has public projects enabled.